**ripgrep matched inside a `.ipynb` and the line looks like quoted gibberish**

*I'm new to notebooks. While upgrading the `anthropic` Python SDK to 1.x, my search hit lines full of quotes and escapes in a Jupyter file. What am I looking at, and can I edit it?*

A Jupyter `.ipynb` file is JSON, and each cell's code is stored as source strings inside it. Your search matched within those strings, so the hits are real. If the notebook is inside your upgrade scope, make the 0.x to 1.x edits in the cell source strings themselves.

Include `%pip install` lines, since one that installs `anthropic` is part of the upgrade too. After editing, the file has to remain valid JSON, so take care with quotes, escapes and commas.